To give Claude desktop control in a new Claude API request, add one object to `tools` and leave out three things that the earlier `computer_20251124` tool needed: a beta header, a `name`, and the display width and height. What remains is just the type:

```json
"tools": [{"type": "computer_toolset_20260801"}]
```

This form is called the computer toolset. It is the current shape for computer use and has GA status.